Long after the trip summary is written, the PHP command behind a fishing-charter company's logbook tool is still running, and the skipper has to kill it by hand. Its loop has no rule for leaving. The event stream of a Claude Managed Agents session is open-ended, so the code that tails it decides when to stop. In the PHP SDK (beta namespace) the exit test has two parts: the event type is `session.status_idle`, and the stop reason is anything except `requires_action`. That stop reason means the session is waiting on your code, so the loop must keep going. After the loop, the stream is closed.

```php
// $stream comes from streamStream() with a streaming Guzzle transporter
foreach ($stream as $event) {
    // handle the event
    if ($event->type === 'session.status_idle' && $event->stopReason->type !== 'requires_action') {
        break;
    }
}
$stream->close();
```